# Decision guide: what each connection path asks of the Claude for M365 setup wizard

An IT admin who deploys the Claude for M365 Office add-ins on a third-party platform picks one of four connection paths. The setup wizard, `/claude-for-msft-365-install:setup` in the `claude-for-msft-365-install` plugin, does different work for each.

| Path | Cloud resources | What the wizard collects or does |
| - | - | - |
| LLM gateway | None | Gateway URL and token, API format, manifest, Azure admin consent |
| Bedrock direct | IAM OIDC identity provider and a role | Manifest, Azure admin consent |
| Vertex AI direct | Google OAuth client (guided), Vertex AI API enabled | Client ID and secret, manifest, Azure admin consent |
| Foundry direct | None | `azure_resource_name`, `azure_api_key`, manifest |

**If requests should route through your gateway,** bring its URL and token. The wizard determines the API format and creates nothing in your cloud account.

**If the add-in should call Amazon Bedrock directly,** expect new AWS resources. The identity provider trusts Microsoft Entra ID tokens. The role carries `bedrock:InvokeModel` and `bedrock:InvokeModelWithResponseStream`, and its trust policy is scoped to the Claude add-in's application ID.

**If the add-in should call Google Cloud Vertex AI directly,** plan for manual work. Creating the Google OAuth client happens in the GCP Console and cannot be automated via CLI, so the wizard walks you through it.

**If the add-in should call a Microsoft Foundry resource directly,** have the resource name and API key ready. Keyless sign-in, where each user's Microsoft Entra ID token authenticates the call, needs further parameters that you add to the generated manifest.